**Reflection after testing an AI assistant**

The reflection step follows a round of tests of Claude or another AI assistant on a topic you know well. Identify which capability showed up most clearly and which limitation appeared. Then ask whether you would have caught that limitation if the topic had been unfamiliar to you. Use the answers to name one task you would feel fine handing to AI right now and one task you would want to keep a closer eye on.